**Q: If I send someone a budgeting artifact I made in Claude, whose bank data does it read, mine or theirs?**

A Claude artifact can read the linked accounts of whoever opens it, on two conditions: that person has Personal Finance (in beta on Pro, Max, and Ultra plans in the US), and they allow Plaid, the network that connects Claude to banks. So a recipient who meets both conditions can have the artifact read their own accounts. Your numbers aren't hidden, however. Any figures in the artifact, saved ones included, are shown to every person who opens it, so check what it contains before you send it.